The organization is the scope of both endpoint rate limits in Claude Managed Agents (beta). The create limit, 300 requests per minute, is set for each organization, and so is the read limit of 1,200 requests per minute. Create endpoints include those for agents, sessions and environments, while read endpoints include retrieve, list and stream. The spend limits and usage-tier rate limits that also apply are organization-level controls too.